Enrichley, maker of a B2B lead plugin for Claude, states that where it acts as controller, its processing relies on legitimate interests under GDPR Art. 6(1)(f). It also says that CCPA/CPRA sale or sharing opt-outs are available. People who want to ask whether Enrichley holds their data, request deletion or opt out can visit https://enrichley.com/data-removal or email privacy@enrichley.com.